At a consulting agency, Hana reassigns contractors between client projects during the day. A program installed at `/usr/local/bin/claude-policy` prints each person's Claude Code rules. She wants those rules recomputed every five minutes, and she wants any run longer than five seconds treated as failed.

Claude Code's `policyHelper` managed setting covers both wishes. The policy helper is an executable that computes managed settings. Its `refreshIntervalMs` field sets the background re-run interval, and five minutes is `300000` milliseconds. Its `timeoutMs` field sets the wait, and `5000` gives a 5-second timeout. Hana writes this in `managed-settings.json`:

```json
{
  "policyHelper": {
    "path": "/usr/local/bin/claude-policy",
    "timeoutMs": 5000,
    "refreshIntervalMs": 300000
  }
}
```

The timeout applies to every run. A timed-out background refresh leaves the existing policy in effect, whereas a timeout at startup makes Claude Code refuse to start.